# Claude Opus 4.8 and Claude Opus 5 as starting points for Claude Fable 5.2

A team on Claude Opus 4.8 (`claude-opus-4-8`) can follow the migration steps written for Claude Opus 5, because the two models match on the points those steps address. The table sets their shared behavior beside that of Claude Fable 5.2 (`claude-fable-5-2`).

| Trait | Claude Opus 4.8 and Claude Opus 5 | Claude Fable 5.2 |
|---|---|---|
| `thinking: {type: "disabled"}` | Accepted (on Claude Opus 5, at effort `high` or lower) | 400 error |
| Forced `tool_choice` (`any`, `tool`) | Accepted | 400 error |
| `computer_20251124` tool | Accepted | 400 error, except on Amazon Bedrock |
| Text between tool calls | `text` blocks | Progress-update `thinking` blocks |
| Legacy zero data retention (Legacy ZDR) | Available | Only if Anthropic expressly authorizes it |
| Input, USD per million tokens | $5 | $8 |
| Output, USD per million tokens | $25 | $40 |
| Prompt cache reads, USD per million tokens | $0.50 | $0.20 |

The row on text between tool calls affects user interfaces. An app that shows this narration must, on Claude Fable 5.2, set `thinking.display` to `"summarized"` or to `"updates"`, which is in beta, and then display the non-empty `thinking` blocks. The `"updates"` value delivers progress updates and hides reasoning, while `"summarized"` delivers both.

Claude Opus 4.8 and earlier models also need extra changes, and those take priority wherever they differ from the Claude Opus 5 steps. Priority Tier is one case: Claude Opus 4.8 supports it and Claude Fable 5.2 doesn't. The prompt caching minimum also falls from 1,024 tokens on Claude Opus 4.8 to 512 tokens on Claude Fable 5.2.